**Q: To be safe I put `await` in front of every single thing I read from an async raw response, headers included. Harmless in `anthropic` Python 1.x, right?**

No, take it off the metadata. In the `anthropic` Python SDK 1.x, an async `.with_raw_response` call returns `AsyncAPIResponse`, where reading the body is awaited and plain attributes never are:

```python
raw = await client.messages.with_raw_response.create(...)
print(raw.headers["request-id"], await raw.text())
message = await raw.parse()
```

The header lookup has no `await`, while `text()` and `parse()` do. Besides `.headers`, the plain attributes are `.status_code`, `.url`, `.request_id`, `.retries_taken`, `.http_response` and `.elapsed`, all unchanged from 0.x.